Consider a PHP service with a globally registered OpenTelemetry tracer provider and two Claude API clients, one of which should produce no SDK spans. The Anthropic PHP SDK handles this per client. Construct the traced client as usual, and give the other one the value `false` for its `openTelemetry` constructor argument, which switches spans off for that client alone.

```php
use Anthropic\Client;

$client = new Client();
$quietClient = new Client(openTelemetry: false); // spans off for this one
```